**Where a failed connector sign-in is reported in the Claude Office add-in**

Two comparisons help when a user can't finish signing in to an MCP server from Claude for M365 on Amazon Bedrock, Google Cloud Vertex AI, Microsoft Foundry, or an LLM gateway. The server itself should match the OAuth sign-in requirements, and its authorization server should match the CORS (cross-origin resource sharing) requirements for connectors. Looking for the error text in the list of connectors won't help, since it appears on the card that "Connect" opens.